**Reading output token usage after a Claude stream in PHP**

*Q: We log output tokens per request. Having moved to `createStream` in the Claude PHP SDK, what's the idiomatic way to end up with a full message object to read usage from?*

Use `MessageAccumulator`, the SDK class that builds the final message out of stream events. Create one with `forMessages()`, pass every event to `accumulate()`, and call `message()` when the loop ends:

```php
use Anthropic\Lib\Streaming\MessageAccumulator;

$accumulator = MessageAccumulator::forMessages();
foreach ($stream as $event) {
    $accumulator->accumulate($event);
}
if (!$accumulator->isComplete()) {
    throw new RuntimeException('The stream ended early');
}

$message = $accumulator->message();
echo $message->usage->outputTokens, "\n";
```

In this code, `$stream` is the value returned by `$client->messages->createStream(...)`. The count you want to log is `$message->usage->outputTokens`, which you read from the assembled message.